**What's actually in the pK-12 Train the Trainer kit on Claude Academy?**

Three pieces, each ready to use. In the Claude Academy course "AI Fluency for pK-12: Train the Trainer", the kit consists of:

1. **The deck**, which is the workshop in slide form for projecting to the room.
2. **The facilitator guide**, which gives you the key points and activity setup that go with each slide.
3. **The learner workbook**, which you hand to the teachers attending so they can practice.

You present from the deck and the guide, while the participants work in the workbook. Together the three cover an AI Fluency session for pK-12 educators.